**A message's `files` field**

`files` in the Claude Compliance API's Get chat messages response lists the binary attachments that the user uploaded, and it can be null. Entries include `id`, `filename`, `created_at`, `mime_type` and `md5`. The `md5` value is the lowercase hex hash of the file's preferred downloadable variant as recorded at upload time, and it is null when no stored hash is available. The download endpoint is:

```
GET /v1/compliance/apps/chats/files/{claude_file_id}/content
```